**Q: If I write `WebFetch(domain:example.*)` as a Claude Code allow rule, could a lookalike host such as `example.evil.com` slip through?**

No. In a WebFetch permission rule, a `*` matches only the text between two dots unless it is a leading `*.` or a bare `*`. With `WebFetch(domain:example.*)`, the host `example.org` matches because `*` stands for `org`. The host `example.evil.com` does not match, because `*` would have to become `evil.com`, crossing a dot.

The two exceptions reach further: `WebFetch(domain:*.example.com)` matches subdomains at any depth, and `WebFetch(domain:*)` matches every domain. Wildcards in WebFetch rules require Claude Code v2.1.172 or later to match fetches.